The deal-team-summary skill in Anthropic's corporate-legal plugin (anthropics/claude-for-legal) tells Claude to load three sources of context. The first is the Deal team briefing section of `~/.claude/plugins/config/claude-for-legal/corporate-legal/CLAUDE.md`, which covers cadence, format and what the business reads. The second is `~/.claude/plugins/config/claude-for-legal/corporate-legal/deals/[code]/deal-context.md`, where `[code]` stands for the deal's code, giving the deal lead and timeline. The third is the current set of findings from the output of the diligence-issue-extraction skill.